Each month a finance manager at a software company reconciles cloud bills and subscription costs, and now she also needs to see what the teams spend on Claude without building a separate spreadsheet. Finout, a company listed under Data and analytics in the Powered by Claude directory, offers a Claude integration for this. Finout works in FinOps, and it describes its job as turning complex, shared spend into reliable ownership, allocation, unit economics and planning. According to Finout's listing, the integration automatically ingests cost and usage data via Claude's Admin API. That data gives teams visibility across models, tokens, service tiers and workspaces. Finout shows these figures alongside other cloud and SaaS spend in one unified view, so she could read Claude costs next to the rest of her bills.